**I'm writing the `while` condition for continuing a long Claude turn. What do I test, and what changes on each pass?**

Test the type of `stop_details.resumption`, and keep looping while it is `available`. That is how a turn continues with Resumable Messages (beta, header `resumption-2026-10-08`) on the Claude API. Each pass has three steps:

1. Add the complete blocks from the response's `content` to `messages`.
2. Set `resumption.token` to the token of that same response.
3. Send the request again, altering only the fields that are allowed to change.

At a stop such as `end_turn` or `tool_use`, `stop_details` has no `resumption` field at all, so handle its absence. Add your own limit too, because a turn can pause many times and every request is billed.